**Putting Claude's reply back into the history**

*I've got the response from `client.Messages.Create` in C#. How do I add it to my message list so the next request includes it?*

Convert each response content block into a `ContentBlockParam` and wrap the result in an `AssistantMessageParam`. In the Claude C# SDK, every block exposes `Json`, which the `ContentBlockParam` constructor accepts:

```csharp
List<MessageParam> messages = [new UserMessageParam { Content = "Review process() in utils.py." }];
var first = await client.Messages.Create(new MessageCreateParams
{
    Model = "claude-opus-5-6", MaxTokens = 1024, System = "You are a code reviewer.", Messages = messages,
});

messages.Add(new AssistantMessageParam { Content = first.Content.Select(b => new ContentBlockParam(b.Json)).ToList() });
```

`Select` and `ToList` come from `System.Linq`, so include that `using`. The list now holds the assistant turn, ready for your next `UserMessageParam`.